A developer building a chat command for a design agency has working Python code that adds a person to a Claude Enterprise team. She copies the call, changes `add` to `remove`, and keeps the arguments as they were. That copy has the IDs in the wrong places.

In the Python SDK, the two group-membership methods of the Admin API (beta namespace) take their arguments in opposite arrangements. `members.add` takes the group ID positionally and `user_id` as a keyword. `members.remove` takes the user ID positionally and `rbac_group_id` as a keyword:

```python
client = anthropic.Anthropic()

client.beta.organization.rbac_groups.members.add(
    "rbac_group_01UvWxYzAbCdEfGhIjKlMn", user_id="user_01AbCdEfGhIjKlMnOpQrSt"
)

client.beta.organization.rbac_groups.members.remove(
    "user_01AbCdEfGhIjKlMnOpQrSt", rbac_group_id="rbac_group_01UvWxYzAbCdEfGhIjKlMn"
)
```

The prefixes make review easy: the first argument starts with `rbac_group_` for adding and `user_` for removing. Both calls require the `write:rbac_groups` scope.